Four things accompany each requirement when Claude drafts a PRD (product requirements document) through Anthropic's product-management plugin. First comes an unambiguous, clear statement of how the feature is expected to behave. Acceptance criteria follow, along with notes on technical considerations or constraints. Any dependency on another team or system gets flagged as well. The instruction to supply all four for every requirement is written in the plugin's write-spec skill.